Blank text where Claude's thinking was expected is normal on newer models. A developer calling Claude Opus 4.8 (`claude-opus-4-8`) with `thinking: {"type": "adaptive"}` can receive a `thinking` block with nothing in its `thinking` field. Two actions follow. Keep the block and send it back to the Messages API even though it looks empty. If a readable summary is wanted, add `"display": "summarized"` to the `thinking` parameter. The cause is the `display` field, which controls what each `thinking` block returns and defaults to `"omitted"` on Claude Mythos Preview and on every Claude 4.7 or later model.